How does a museum educator hand over a dozen worksheets and images to a visiting school when they all sit in one chat with Claude? She wonders whether she must send each file separately, one after another.

She does not have to. The WeTransfer plugin for Claude can share one file or many files at once, and it returns a download link that is ready to share. With her WeTransfer account connected, she asks for the whole set of worksheets and images to be shared, and the plugin uploads them to WeTransfer. She can then forward the link to the teacher. The same plugin serves her just as well on a day when only a single handout needs to go out.